Two schema failures in a row on one Claude API request are the cue to compare the prompt with the JSON schema and confirm that both call for identical keys and values. After only one failure, sending the request again may be enough, with two things to remember: a request on a message thread goes out as a new thread, and server tools may execute another time. This recovery sequence applies to structured outputs on Claude Opus 5.6 and Claude Sonnet 5.6 that end in `stop_reason: "schema_enforcement_failed"`.